Windsor.ai for Social Media, a Claude marketplace connector, can make three kinds of change on Instagram. It can publish image, Reel, carousel and story posts. It can reply to, hide, unhide or delete comments. It can also delete published media. According to the connector's listing, Claude asks the user to confirm each change before it runs.